`/commercial-legal:renewal-tracker`, `/commercial-legal:amendment-history` and `/commercial-legal:escalation-flagger` belong to the commercial-legal plugin of Anthropic's Claude for Legal. The renewal tracker shows contracts whose cancel-by deadlines fall within 90 days. The amendment history command traces how a contract changed across the base agreement and its amendments. The escalation flagger routes a contract issue and drafts the ask that goes with it.